**Q: Output tokens per tau2-bench simulation: do I just add up `completion_tokens` on the assistant messages?**

Yes. The eval-audit-and-sweep skill from Anthropic's "Picking the Right Model" workshop gets output-token totals by summing `messages[*].usage.completion_tokens` over the messages whose `role == "assistant"`. Each simulation in the `simulations` list of a tau2-bench `results.json` has its own `messages` list, so the sum is taken per simulation. The skill's own expression applies the role filter and falls back to an empty dict when a message has no usage:

```python
# s is one entry of the simulations list
out = sum((m.get('usage') or {}).get('completion_tokens',0) for m in s['messages'] if m.get('role')=='assistant')
```